**`tool_runner` with both toolsets in Python**

`client.beta.messages.tool_runner` in the Claude Python SDK accepts a browser toolset and a computer toolset (both beta) together. Here `MyBrowser` and `MyDesktop` are your own driver classes, and `backend`, `url_policy`, `display` and `confirm` are also yours. Setting `run_tools_eagerly=True` lets a call start before the response ends.

```python
with (
    MyBrowser(backend, url_policy=url_policy) as browser,
    MyDesktop(display, confirm=confirm) as desktop,
):
    runner = client.beta.messages.tool_runner(
        model="claude-opus-5-6",
        max_tokens=1024,
        tools=[browser, desktop],
        messages=[
            {
                "role": "user",
                "content": "Copy the heading on example.com into the open text editor.",
            }
        ],
        stream=True,
        run_tools_eagerly=True,
    )
    for stream in runner:
        print(stream.get_final_message())
```